**So agents and memory are covered. What about vaults, skills, scheduled runs and the sessions themselves, can Terraform own those for Claude Managed Agents too?**

Everything on your list except sessions. The beta Anthropic Terraform provider has these additional Managed Agents types:

- `anthropic_beta_environment` for environments
- `anthropic_beta_vault` for vaults, and `anthropic_beta_vault_credential` for the credentials in them
- `anthropic_beta_deployment` for deployments
- `anthropic_skill` for skills, with no `beta` in the type name

Sessions are never created by Terraform. Either your application starts one, or a deployment starts it on its schedule. For scheduled runs, then, the thing you declare is the deployment. For sessions your own code starts, output the IDs the session needs. These types don't apply with `platform = "bedrock"`, where only the Amazon Bedrock types are used.